An in-house lawyer finishes reading a long review of her company's dependencies and thinks, "Fine, but what do I do now?"

The oss-review skill in the ip-legal plugin of Anthropic's claude-for-legal repository tells Claude to end the review with a next-steps decision tree, following the `## Outputs` section of the plugin's CLAUDE.md. The tree has five default branches: draft the X, escalate, get more facts, watch and wait, and something else.

Those defaults are a starting point, not a lock-in. Claude is told to customize the options to what the review just produced, so the branches she sees reflect her actual findings rather than a generic menu. Claude does not choose among them. In the skill's words, "The tree is the output; the lawyer picks."